Over several months, a sales-assistant codebase has collected beta names in a shared list, and three of them look like near duplicates that differ only by date. All three begin with `mcp-client`. That prefix marks the beta headers of the MCP connector (beta), the Messages API feature for reaching remote Model Context Protocol servers, and each of these names turns on a different version of the connector.

The fix is to choose a single MCP beta header that the platform in use accepts, from `mcp-client-2026-11-21`, `mcp-client-2026-09-15` and `mcp-client-2025-11-20`, and drop the others. Names for unrelated betas stay. They travel in the same `anthropic-beta` HTTP header, separated by commas:

```
anthropic-beta: mcp-client-2026-09-15,inline-tools-2026-09-15
```

The one-header rule covers only the `mcp-client` family, so the request above has one connector version plus one other beta.